Across 40+ languages, code can be checked for quality problems and for security problems by one plugin in the Claude plugin marketplace. On the quality side its coverage takes in code smells, duplication and complexity; for security it covers SAST, short for static application security testing, and secrets detection. That plugin is SonarQube, made by SonarSource.